**Voice features under the HIPAA configuration**

Voice dictation, transcription, voice mode and read-aloud are all available in Claude Code (local mode) and Cowork (local mode) when a Claude Enterprise organization has the HIPAA configuration applied. Local mode means a session on the member's own computer: Claude Code in the terminal, the Code tab of Claude Desktop, or Cowork in Claude Desktop. The configuration brings those sessions under Anthropic's Business Associate Agreement (BAA), and the BAA covers these four voice features, so members can use them with protected health information (PHI).